The Rating Distribution table in the calibration template of the `performance-review` skill (Anthropic's human-resources plugin) sets a team's ratings, as a count and as a share of the team, beside a Company Target column:

```markdown
| Rating | Count | % of Team | Company Target |
|---|---|---|---|
| Exceeds Expectations | [X] | [X]% | ~15-20% |
| Meets Expectations | [X] | [X]% | ~60-70% |
| Below Expectations | [X] | [X]% | ~10-15% |
```

The target figures are approximate ranges written into the template itself.